**How do I keep the QuickBooks payables aging detail call small, and where does the full total come from?**

The QuickBooks report traps file in Anthropic's Small Business plugin tells skills to constrain `qbo_accounting_get_ap_aging_detail`, since aging reports otherwise overflow the output limit. Two parameters do the narrowing: `due_before` sets a date window, and `vendor_name` limits the call to one vendor. A constrained call returns only part of the book, so the whole-book payables total is taken from somewhere else, namely the accounts payable (A/P) line on the balance sheet. The file describes that line as always the whole book and always small.